**My agent kept working for six turns after reading a malicious ticket**

*A tool returned a support ticket with hidden commands in it, and I only noticed later. Is blanking that output all a Claude API agent needs?*

It's the first of three jobs. Swap the content of that `tool_result` for a brief note, something like "removed: contained injected instructions". The block itself stays, because the `tool_use` that requested it must have a result. Second, delete all `thinking` and `redacted_thinking` blocks later than that result; they could repeat the commands and you can't look inside or change them. Third, go through each tool call made during those six turns and reverse whichever ones need reversing.